Three tools appear in the listing of one legal research plugin in the Claude marketplace:

```
find_legal_sources
get_court_ruling
get_legal_source_provisions
```

They belong to a read-only connector that retrieves and reports legal material from the Aptus.AI platform and leaves the conclusions to the AI assistant. The plugin that supplies this set of tools is Aptus.AI - NextOS.